An existing Model Context Protocol (MCP) client or server that uses Roots, Sampling or Logging keeps working while those features are in their deprecation period. Their types stay in the protocol and capabilities are negotiated exactly as before. Maintainers are still expected to avoid new work on top of the three features and to prepare for the day they are removed. These are the terms of SEP-2577, the deprecation proposal dated 2026-04-14.